A clinical operations manager is running a trial with sites in Germany and the United States, and her team wants to use AI on participant records. Which privacy rules should she raise with the legal department? Anthropic's Enterprise AI Transformation Guide for Life Sciences says that when AI touches patient data in clinical trials or real-world evidence, privacy frameworks may apply, including GDPR in Europe and HIPAA in the United States. The trigger is contact with patient data, and it covers both settings, trials and real-world evidence. The guide says these frameworks "may apply," so it does not claim they govern every case, and "including" signals that the two named are not a complete list. With sites on both continents, she brings both GDPR and HIPAA to the conversation and asks counsel to determine which ones cover the planned use.